**Decision guide: choosing a skill in WordPress Lead Generation & CRO - Automations.app**

The WordPress Lead Generation & CRO - Automations.app plugin in the Claude marketplace includes several skills for sites with lead problems. The descriptions below follow the plugin's listing and are sorted by symptom.

*A page gets no quote requests, demo bookings or subscribers, and the cause is unknown.* Use wordpress-lead-generation-audit. It works on an exact public URL for a WordPress service, SaaS or publisher site, diagnoses why the conversions are not coming, and ranks conversion friction, meaning obstacles that keep visitors from acting, using evidence from the page.

*The form itself needs work.* Use wordpress-contact-quote-form-optimizer, which tunes a contact, demo or quote form for both completion and lead quality. Its drafts cover required and optional fields, consent, and placement for Gutenberg, Elementor or shortcodes.

*The form reports a successful submission, yet leads or notifications are missing.* Use wordpress-missing-leads-troubleshooter. Working from redacted evidence, it distinguishes among three kinds of failure: acceptance of the submission, the notification email, and routing into the CRM (the customer relationship management system where leads are tracked).

*Leads arrive, but their quality and origin are unclear.* Use wordpress-lead-quality-attribution. It measures qualified leads from a WordPress URL with aggregate reports and diagnoses attribution, coverage of UTM link tags, accepted form events and CRM-qualified counts. It can also compare forms or popups against each other on the qualified leads they produce.